`@anthropic-ai/claude-agent-sdk` is the npm package for the TypeScript Claude Agent SDK. The `/new-sdk-app` command in Anthropic's agent-sdk-dev plugin installs it with the `@latest` tag (or by specifying the latest version):

```bash
npm install @anthropic-ai/claude-agent-sdk@latest
```

Once installation finishes, the version that was installed can be confirmed either by looking in package.json or by running:

```bash
npm list @anthropic-ai/claude-agent-sdk
```